**A menu's link styling leaks onto "Log in with Claude"**

A header menu styles every link inside it through a `.nav a` rule, and "Log in with Claude" sits in that menu. The menu rule can win over the button's own CSS, leaving colors or sizes that differ from the design specified for Claude Platform OAuth, which is in beta. Linked billing buttons are exposed to the same conflict. The repair belongs in the site's rule: rewrite it so that it doesn't apply to elements whose class is `claude-button`.